FullEnrich's MCP tools, the tools that the FullEnrich plugin makes available in Claude, do not enforce a separate pre-spend confirmation gate. In other words, the tools themselves do not require a distinct approval step before credits are spent. Enrichment, reverse email lookup and search exports all consume credits, so the FullEnrich listing in the Claude marketplace advises users to review the scope and the requested fields with their assistant before execution.